Midway through a reorganization at a moving company, the access-sync job is due to update which crews can use which Claude Enterprise plugins. The company's own encryption key has just become unavailable and plugin uploads are failing, so the developer considers postponing the sync too.

There is no need to hold it because of the key. In the Plugins API, installation settings control who can use an organization-owned plugin, for the whole organization or for one group. They work normally while a customer-managed encryption key is unavailable, so administrators can still read, set, and remove them:

```
GET    /v1/organizations/plugins/{plugin_id}/installation_settings
POST   /v1/organizations/plugins/{plugin_id}/installation_settings/{target}
DELETE /v1/organizations/plugins/{plugin_id}/installation_settings/{target}
```

The outage does affect neighboring steps. If the job picks plugins by `display_name`, that field reads `null` until the key is restored. Archive downloads, creates, version creates, and served-version changes return `400` in the meantime.